A SyntaxError in Zoom's embedded browser, in an app that loads the Zoom Apps SDK from the CDN, can come from declaring a variable with `let zoomSdk`. That name is already taken, because the CDN script sets `window.zoomSdk` globally. The fix given by the zoom-apps-sdk skill of the partner-built Zoom plugin, kept in Anthropic's knowledge-work-plugins repository, is to choose another name:

```javascript
let sdk = window.zoomSdk;
```

Apps that install the SDK from NPM are unaffected, since the import scopes the variable to the module:

```javascript
import zoomSdk from '@zoom/appssdk';
```